**Our chat channel got the same Safety Notice posted twice. Did Anthropic revise it, or is my polling wrong?**

Neither, most likely. Safety Notices, Anthropic's messages about your Safety Cases or organization, never change, but list results can repeat. Match them by `id` and skip any you've already posted.

In the Safety Cases API (beta, part of the Compliance API), notices are polled by creation time. Send `created_at[gte]` together with `order=asc`:

```
GET /v1/compliance/review/notices?created_at[gte]=2026-11-27T18:00:00Z&order=asc
```

After reading every page, store the largest `created_at` you saw and use it on the next run. Don't carry over the update-based approach used for Safety Cases, since Safety Notices have no `updated_at` and no `order_by`.